An Owner looking for a toggle to enable Claude Code Review, Claude Security, Claude Tag, Dispatch, or Cowork in the cloud won't find one once a Claude Enterprise organization has the unified HIPAA configuration. That configuration also rules out MCP tunnels, self-hosted environments, the built-in browser, computer use, "Skip all approvals" mode, and web fetch, even in cloud sessions. Channels, the plugin directory, Claude Code usage analytics, session export, feedback, external sharing of artifacts, and the new beta version of projects can't be switched on either.